Halfway through the fiscal year, the director of a community food bank needs to show her board whether spending is on track and what happens if donations dip. The board members want to follow the arithmetic themselves in the spreadsheet.

For this, the Google Sheets Skills - Automations.app plugin in the Claude marketplace offers the skill `google-sheets-budget-forecasting`. Its purpose is to build transparent forecasting, budget pacing, and scenario models in Google Sheets. Each of the three maps onto one of her needs. A forecast projects the remaining months, budget pacing speaks to whether spending is on track, and a scenario model handles the question about lower donations. The word "transparent" in the skill's description is the part that matters to a board that wants to follow the numbers.